Five platforms accept `claude-opus-4-8` as the model ID for Claude Opus 4.8: the Claude API, Microsoft Foundry, Claude Platform on AWS, Claude Models on Google Cloud (Google managed), and Claude Models on Google Cloud (Anthropic managed). Amazon Bedrock is the exception, since its identifiers for Claude Opus 4.8 carry prefixes such as `anthropic.`.